A cleanup script in a cloud sandbox with `limited` networking reads a session and then deletes a memory store, both through the Claude API. With a key from the organization that runs the session, the read is not affected but the delete fails. With another Claude organization's key, both calls fail. These outcomes come from the Claude API restrictions on limited sandboxes in Claude Managed Agents (beta), where some errors arrive in stages.